Two core facility managers disagree over lunch. One says a tool matters when everybody uses it, and the other says it matters when nothing else can do the job. The Optimization Function Selection skill in Anthropic's bio-research plugin supports both, because its Technology Development framework counts a high score on either breadth of use or criticality as sufficient.

Its example of a widely used but not critical technology is BLAST. The skill describes it as used in countless projects and rarely the critical tool, yet with enormous cumulative impact.

Cryo-electron tomography is its example of the reverse, not widely used but highly critical. The skill calls it too complicated for broad adoption, but says it generates stunning data that is impossible to get otherwise: "When you need it, nothing else works." Each manager is describing one of the framework's two axes.